**Two sanity checks for the wording of rubric criteria, please.** I'm turning user complaints into an eval rubric for our Claude research tool.

First, check that each criterion states the principle behind the complaint. When someone says "it shouldn't cite Wikipedia," the criterion to write is "cites credible sources." Hard-coding that one domain captures the example they happened to notice and misses the general concern.

Second, read the criteria against each other and look for two that score the same underlying thing. If a pair does, that quality gets counted twice in the grade, so fix the overlap before you run the grader on pilot cases.